Karl inherited a fifteen-year-old order system and wrote up how its odd batch jobs work. He wants Claude Code to draw on those notes whenever a task touches that system. His teammates, though, have nothing to gain from running the notes as a command, since they describe things and perform no action.

A Claude Code skill with `user-invocable: false` in its frontmatter fits this case. Only Claude can invoke such a skill, and the user can't. The field is intended for background knowledge that isn't actionable as a command.

```yaml
---
name: legacy-system-context
description: Explains how the old order system works
user-invocable: false
---
```

The description stays in context, so Claude knows the skill is available, and the full notes load when Claude invokes it. Typing `/legacy-system-context` is no longer a way for users to run it.